A web agency runs a Claude API agent that repairs accessibility defects on client sites, and a developer proposes a low output ceiling as a quick saving. In a trial, the average bill per attempt falls, which looks like success.

The number to watch is cost per solved task. In Anthropic's coding runs, a tight `max_tokens` cap cut off a large share of attempts, and few of those were solved. Capped runs spent less per attempt and bought proportionally fewer solves, so cost per solved task did not improve. The model never sees the cap and simply stops mid-thought with `stop_reason: "max_tokens"`.

`max_tokens` is therefore a backstop, not a tuning knob. The agency sets it to 64,000 for this agentic work, or to the value the Effort parameter documentation recommends for its model, and divides spend by defects actually fixed.